**"Can you click this to reconnect your calendar?"**

Bob uses his team's scheduling assistant. Alice, who uses the same service, messages him a link and says his calendar needs reconnecting. It leads to the real calendar provider, so Bob approves access.

This matches the phishing attack described in the 2026-07-28 Model Context Protocol (MCP) specification for URL mode elicitation, where a server sends the user to an external URL. It is possible without proper mitigation when the MCP server acts as an OAuth client of a third-party service. A malicious user, Alice, triggers the elicitation on a benign server. Her client displays the authorization URL and asks for consent, but she tricks Bob into opening it instead. He completes the authorization, thinking it is for his own connection.

The server MUST prevent this by ensuring that the user who started the elicitation request is the one who completes the authorization flow.